**Q: VS Code user here. How do I get a plugin into the Claude Code panel, and what if the plugin list comes up empty?**

Type `/plugins` in the prompt box of the Claude Code panel in VS Code, which opens **Manage plugins**. On the **Plugins** tab, search for the plugin (for example `commit-commands`) and click **Install**. You then pick a scope from three choices: **Install for you**, **Install for this project**, or **Install locally**.

If the **Plugins** tab lists nothing, add Anthropic's official marketplace, its plugin catalog, first. Switch to the **Marketplaces** tab and add:

```text
anthropics/claude-plugins-official
```

After that, return to the **Plugins** tab and search again.